`ResultMessage` is the class the Python Claude Agent SDK uses for an agent's result message, and it begins the check made before reading structured output, the JSON validated against the developer's schema. Inside the `async for` loop over `query()`, the pattern is:

```python
if (
    isinstance(message, ResultMessage)
    and not message.is_error
    and message.structured_output
):
    print(message.structured_output)
```

The three conditions establish that the message is a `ResultMessage`, that it isn't an error, and that `structured_output` contains data. `ResultMessage` is imported from `claude_agent_sdk`.